**Undoing code changes and checking plan limits in Claude Code**

To undo code changes made during a Claude Code conversation, a user rewinds that conversation with the `/rewind` command. To see how their plan is limited, they run `/usage`. Both commands first appeared in the same version that brought a native extension for VS Code and gave the whole app a visual refresh. That version was 2.0.0 of Claude Code, Anthropic's terminal-based coding agent.